Anthropic's libraries, its client SDKs, and the `ant` CLI all leave the developer in charge of each Claude API call: the developer sends every request and handles every response. A higher level of tooling provides the agent loop, tool execution, and runtime. Three products work at that level, namely Claude Code, the Claude Agent SDK, and Claude Managed Agents, and they are the choice when those parts should come supplied.